**How have people actually reacted to Adalat AI's WhatsApp court helpline?**

Early feedback was strong, according to Anthropic's case study of Adalat AI, a legal-tech nonprofit building justice technology for courts in India. The helpline is a WhatsApp chatbot built on the Claude API that lets people look up their court case, download orders, and read them summarized and translated. Co-founder and CEO Utkarsh Saxena described the reaction this way: "They're very surprised that this is accessible on WhatsApp." He added, "The idea that they can chat on WhatsApp and get the actual document and then also get it translated and summarized has been transformative." The account is Saxena's description of early users, and it came with no survey figures.